**Moved our style guide behind a tool and a few eval cases started failing. Coincidence?** *Token spend dropped nicely, so I'd like to keep the change.*

Probably not a coincidence. Taking a large reference document out of every Claude API prompt and serving it through a tool or skill pays off when each call needs only a section of it. The move backfires in two cases: when most of the document is needed per call, or when the eval shows misses on cases that hinge on rules the model has to go looking for.

Check whether your failing cases depend on such rules, and repeat the trials so that you aren't reacting to a one-case swing. If the misses hold, put the guide back in the prompt, where prompt caching can reduce the repeated cost.